**A conformant MCP SDK may lack extension negotiation on `2025-11-25`**

An SDK can conform to Model Context Protocol (MCP) version `2025-11-25`, or an earlier one, without offering any way to advertise extensions, since the published schemas for those versions leave the field out. Consistent extension behavior between old and new protocol versions is nonetheless a goal. For that reason, an SDK with the ability to pass the data along during `initialize` is encouraged, though not obliged, to carry `capabilities.extensions`.